When SOX 404 testing turns up a problem with a control, it can be sorted into one of three categories: Deficiency, Significant Deficiency or Material Weakness. Claude is instructed to make this classification for any identified deficiencies at step 6, named Document Control Assessment, of the sox-testing skill. That skill is found in the finance plugin of Anthropic's knowledge-work-plugins GitHub repository. Such a classification is not audit or legal advice, and qualified financial professionals should review it before it enters audit documentation.